The MCP Security Interest Group, which serves as the first stop for security topics specific to the Model Context Protocol (MCP), received its initial charter on 2026-06-13. That date was the first entry in the charter's changelog. A later entry, dated 2026-08-26, recorded the group's restructuring as a routing group.